Audio, video, scene templates, contact sheets, and layouts are the subjects that show up in six tool names on a Claude marketplace listing. The names are `picsart_media_analyze_audio`, `picsart_media_describe_video`, `picsart_media_describe_scene_template`, `picsart_media_contact_sheet`, `picsart_media_diff_layouts`, and `picsart_media_layout_lint`. They form part of the tool list for Picsart Media Studio, the plugin that turns plain-language requests into editable scenes.